**How does a session come to have Anthropic-managed secrets?**

Someone running an agent session on Claude Managed Agents (beta) may want Anthropic to look after the credentials that the work depends on. The resource built for this purpose is the vault, a store of credentials managed by Anthropic for the developer. To give a particular session a vault, the developer takes the vault's ID and includes it in that session's `vault_ids`. The value listed is the ID of the whole vault, the container that holds the individual secrets.